A user who tries to toggle hookify rules before creating any is pointed to the plugin's main command, `/hookify`. The message that Claude is told to give is "No hookify rules configured yet. Use `/hookify` to create your first rule." It applies when no rule files match the pattern `.claude/hookify.*.local.md`, and it comes from the configure command of the hookify plugin in the anthropics/claude-plugins-official repository.